**Filtering workspaces by user profile in the Anthropic C# SDK**

Narrowing a workspace listing by user profile became available in the Anthropic C# SDK on 2026-12-07, through the `user_profile_ids` filter. Organization skills analytics began including a plugin identifier that day under the name `plugin_id`, and workspaces gained an error code concerning storage capacity, `storage_capacity_reached`. The release carrying these three changes was version 13.18.0.